**Claude Code: where do custom Skills go on disk, and is a single loose Markdown file OK?**

There are two locations. Put a personal Skill under `~/.claude/skills/` and a project Skill under `.claude/skills/`. In either place, an Agent Skill is a directory that contains a `SKILL.md` file, so give each Skill its own folder:

```
~/.claude/skills/meeting-notes/SKILL.md
.claude/skills/release-checklist/SKILL.md
```

The first path above is personal and the second belongs to a project. `SKILL.md` starts with YAML frontmatter holding the required `name` and `description` fields, followed by the instructions. Claude Code discovers Skills in these directories and uses them automatically, with no API upload involved.